Before a manufacturing firm adopts a new AI model, its head of security asks the platform team where the safeguards come from. She wants to know whether they come from the company that makes the model, from the cloud provider that hosts it, or from both.

With Claude on Google Cloud, Anthropic's answer is both. The offering, which runs Anthropic's Claude models on Google Cloud, combines contributions from the two companies. Anthropic supplies what it calls its safety-focused models. Google Cloud supplies the infrastructure, unified governance, and security controls. Anthropic describes this combination as "safety at every layer." In its reply, the platform team can attribute the safety focus of the models to Anthropic and the governance and security controls to Google Cloud, noting that the description is Anthropic's own.